# How to edit a Claude draft in place

Claude can revise one passage of a draft without touching the rest. Anthropic announced this in its changelog under the title "Highlight part of a draft and Claude edits it right there," and filed it under the product Claude and the feature Artifacts. It applies to drafts that Claude writes in chat or in Cowork.

## Steps

1. **Have Claude write a draft.** A report, a plan and a brief are all examples of drafts that Claude can write in chat or Cowork.
2. **Look next to the conversation.** The draft opens in a side panel beside the chat.
3. **Highlight the passage to change.** The selection marks the spot that Claude should work on.
4. **Type the change you want.** Anthropic's illustration of the feature shows a draft in the side panel with one passage tinted and a one-line edit bar above it.
5. **Let Claude make the edit.** It changes the selected spot and leaves alone the parts you liked.

## What you can skip

Two chores drop out of the process. You do not have to move to another app to get the change made, and you do not have to describe which paragraph you mean. The highlight identifies the location, so the instruction you type can be about the change itself.